Grace is wiring up sign-in for a service that lets Claude read customers' projects in her landscape design app. Her login system only accepts applications it recognizes, and she wonders whether she has to create an entry for Claude by hand or whether Claude can introduce itself.

Her service is an MCP (Model Context Protocol) server using OAuth, and her question concerns client registration, meaning how Claude gets a client identity with her authorization server. Claude can register itself through Dynamic Client Registration (DCR). If Grace's authorization server supports DCR, Claude can obtain its identity that way.

A server without DCR isn't shut out. There are other ways to register Claude as an OAuth client and give it a client identity. Her first step is to find out whether her authorization server supports DCR, since the answer decides which path she takes.